"The Complete Guide to Building Skills for Claude" is a guide that Anthropic published on claude.com. Its subject is how to build effective skills, which are folders of instructions that teach Claude to handle specific tasks or workflows. Coverage runs from planning and structure to testing and distribution. The guide addresses people who are building a skill for themselves, for their team or for the community, and it includes practical patterns and real-world examples throughout.